**Q: What does a prompt for a multi-sheet workbook look like with Claude's `xlsx` Skill? I want growth numbers and charts as well as a table.**

The Claude Cookbook notebook "Claude Skills for financial applications" (October 15, 2025, Python) prompts the `xlsx` (Excel) Skill sheet by sheet, naming each sheet and listing its contents. The first sheet, "Quarterly KPIs", gets the 2024 data followed by these requests:

```text
Add:
- Quarter-over-quarter growth calculations
- Average and total rows
- Conditional formatting for trends
- Line chart showing revenue trend
- Column chart showing customer count
```

The second sheet, "YoY Comparison" (year over year), compares Q4 2024 with Q4 2023 for all metrics, calculates percentage changes and highlights improvements. The prompt closes with "Professional formatting with headers and borders."